A city's pothole-report agent merges duplicate reports and assigns repair crews. Asked to shorten the wait, a developer lists test settings that all make the model work less than it does by default, reasoning that more work can only mean more seconds.

The list is missing half its range. Effort on the Claude API sets how many tokens the model spends, and in a loop it usually changes the number of calls too. When tuning for latency, sweep levels above the default as well as below it, and let the eval show the result. Keep to the levels that the model accepts with the `thinking` setting the code sends.

A higher effort level is a lever that costs money. If one performs well for the pothole agent, whatever it adds per task counts against the project's cost limit, and has to fit within it.